**Q: I've written plenty of prompts, so I was going to put my most polished one into the first evaluation run. Any reason not to?**

Claude Academy's "Claude with Amazon Bedrock" course recommends the opposite: begin with a simple, naive prompt to establish a baseline, meaning a first score that later versions are measured against. In the course's athlete meal plan example, the baseline asks one short question and lists four inputs. As a Python f-string, with `prompt_inputs` holding a test case's values, it reads:

```python
prompt = f"""
What should this person eat?

- Height: {prompt_inputs["height"]}
- Weight: {prompt_inputs["weight"]}
- Goal: {prompt_inputs["goal"]}
- Dietary restrictions: {prompt_inputs["restrictions"]}
"""
```

Once that version has been evaluated, you apply prompt engineering techniques and re-evaluate to verify that performance improves.